Claude API token counting is subject to the prefix check, which tests whether the content before a thinking block has changed since Claude produced that block. When a block fails, a counting request can end in the 400 error "The block is bound to a different conversation". The request accepts `prefix_mismatch_behavior` when it carries the beta header `anthropic-beta: thinking-binding-controls-2026-08-01`. This applies to models with preserved thinking, such as `claude-opus-5-6`. The value below drops the invalid blocks instead of failing:

```json
{
  "thinking": {
    "type": "adaptive",
    "block_binding": {
      "prefix_mismatch_behavior": "drop_block"
    }
  }
}
```